**How to find out how to answer a notice from Anthropic**

If Anthropic asks your organization a question in a compliance review notice (kind `question`), the instructions for replying are in the notice's own text. A warning (kind `warning`) or a report of an action taken (kind `action_taken`) may or may not need an answer, and when it does, the text says how to give one. In the Claude API's beta Compliance API, that text is the `message` field of the notices returned by List Review Notices.